An internal assistant for warehouse staff carries a long instruction telling Claude to write "[source: ...]" after every sentence, plus a regular expression that parses those markers. Some manual pages are fetched ahead of time, and others come back from a lookup tool.

The homemade markers are unnecessary on the Claude Messages API. When the pages are sent as `search_result` blocks, which pair text with a `source` and `title`, a supported model such as `claude-opus-5-6` attaches citations automatically whenever it uses their information. Delivery makes no difference: blocks returned in a tool result and blocks placed directly in a user message are both cited, with no special prompting.

The condition is that each block carries `"citations": {"enabled": true}`, because citations are disabled by default. All search results in a request must share that setting. A prompt asking for only JSON might yield few or no citations.